**Q: I looked up a prospect through the Common Room plugin and Claude gave me their role and company but no openers or persona. My guess is that's deliberate because the data came from Prospector?**

Yes, it's deliberate. The plugin's contact-research skill, in Anthropic's `knowledge-work-plugins` repository, states that conversation starters, persona inferences and engagement assessments need real signals, and it tells Claude not to produce them from sparse data or from Prospector. Prospector is where Claude looks up people who aren't in your Common Room workspace, and it has no activity, scores or Spark research. The same restriction applies to a contact already in the workspace whose record is thin, such as one with only name, title, email and tags.